**Marking sessions as favorites, archived or needing review**

A session browser often lets people star a conversation, archive it, or flag it for review. With the Python Claude Agent SDK (from v0.1.51), each of these states can be a single string label on the session, chosen by your product, such as `"favorite"`, `"archived"` or `"needs-review"`. Setting the label and clearing it both go through `tag_session()`; supplying `None` as the tag clears it.

```python
from claude_agent_sdk import tag_session

tag_session(session_id, "needs-review", directory="/path/to/project")
# later, once the review is done
tag_session(session_id, None, directory="/path/to/project")
```